**Domain filtering for web access in Claude Managed Agents: possible? Mandatory?**

Possible, and optional. Claude Managed Agents, Anthropic's beta agent harness, includes built-in web search and fetch tools. Search queries the web, and fetch retrieves the content at a URL. You can restrict these tools with an allowlist of domains or with a blocklist of domains.

An allowlist names the domains the tools may use, which suits an agent that should answer only from a few reference sites. A blocklist names the domains to keep out, which suits an agent that browses widely but should skip certain sites. Neither list is required for the tools to work.